# Worked example: a platform administrator and the Claude apps gateway

Consider a hypothetical administrator whose company runs Claude Code on Amazon Bedrock. She reads in Anthropic's changelog that the Claude apps gateway is now available, and she notes that the entry is tagged for IT and admins and for the API account type. The gateway is a self-hosted control plane, a central layer for managing Claude Code on the company's cloud provider.

**Listing what she would host.** The footprint has two parts. The gateway itself runs on Linux as a single stateless container. Behind that container sits a PostgreSQL database.

**Listing what would go away.** Her current setup has three pieces that, according to Anthropic, the gateway replaces. Each developer holds an individual cloud credential. Settings are pushed out to every laptop. A separate tool is used to find out who spent what.

**A developer joins.** Suppose the gateway is now running and a new engineer starts. The administrator adds him to the company's identity provider, the system that manages employee accounts and logins. With the gateway, that addition is what onboarding means.

**A developer leaves.** Later another engineer departs. Offboarding is the reverse action: the administrator removes her from the identity provider.

Anthropic states the rule for both cases in one sentence: "Onboarding a developer means adding them to your identity provider, and offboarding means removing them."